Two runs of the same ten-request batch cost $0.0060 and $0.0194 per task in the August 2026 Claude Cookbook cost-optimization guide, both on Sonnet at medium effort with an explicit breakpoint on the system prompt. The cheaper run reused the cached prefix, while the pricier one mostly wrote it anew. Concurrent execution explains the gap: on the Claude API, prompt cache hits within a Batch API job are best effort, not guaranteed.